Every night, a warehouse reporting job asks Claude to run scripts over inventory data. To spot failures, the developer searches Claude's prose for words such as "error", which misses some broken runs and flags some good ones.

The Claude API reports the outcome in a structured way. With the code execution tool, which runs code in a sandboxed container, Claude gains `bash_code_execution` for shell commands and `text_editor_code_execution` for creating, viewing and editing files. The output of a code run arrives in a `bash_code_execution_tool_result` block, and its `return_code` tells you whether the run succeeded or failed. The job should check that field instead of scanning text. Results of file operations arrive in a different block type, `text_editor_code_execution_tool_result`, so the job reads those blocks to learn how a file creation or edit turned out.